# Design note: serving long Claude Fable 5.2 conversations from more than one account

**Context.** A research assistant runs long conversations on Claude Fable 5.2, and the team wants to route traffic through several accounts and platforms.

**Where the model runs.** Claude Fable 5.2 can be called on:

- the Claude API, with no access approval needed
- Amazon Bedrock (`bedrock-runtime`)
- Claude Platform on AWS
- Claude Models on Google Cloud (Anthropic managed)
- Claude Models on Google Cloud (Google managed)
- Microsoft Foundry

**How large a conversation can grow.** The default context window is 1M tokens, and a single request can generate as many as 128k output tokens. Claude Mythos 5.2 has the same two limits.

**The constraint.** Thinking blocks, which hold the model's earlier reasoning, are account-bound on Claude Fable 5.2 and Claude Mythos 5.2. They are usable by the account that generated them and by accounts linked to it. A block arriving from any other account is discarded by the API before it reaches the model. The request still succeeds, so monitoring that watches only for errors won't reveal the loss.

**Decision.** Record which account began each conversation, and send later turns through that account or a linked one.

**Detection.** On the Claude API and on Claude Models on Google Cloud (Google managed), send the beta header `thinking-binding-controls-2026-08-01`. The response then reports each discarded block in `input_transformations`, marked with:

```text
reason: "organization_binding_mismatch"
```

The team logs those entries as routing mistakes. Because this reporting is specified for those two platforms, routing on the others relies on the recorded account.